**A heavy login profile getting in the way**

Gareth is a systems administrator whose login profile prints a banner and loads a pile of tooling. He doesn't want any of that involved when Claude Code runs a command, and he has been commenting out parts of the profile before each session.

An environment variable solves this without touching the profile. Claude Code 1.0.124 (September 25, 2025) added `CLAUDE_BASH_NO_LOGIN`, which skips the login shell for the BashTool, the tool Claude Code uses to run bash commands. It takes effect when set to 1 or true:

```bash
export CLAUDE_BASH_NO_LOGIN=1
```

Gareth sets the variable before starting Claude Code and can restore his profile to normal. Running `claude --version` confirms that he has 1.0.124 or later.